`default_config` and `configs` work together on a Claude Managed Agents (beta) toolset to combine server evaluation with a human checkpoint. In this Python SDK call, the default of `auto` has the server evaluate calls to the agent toolset's tools, while the override puts `bash` under `always_ask` so that each of its calls waits for approval.

```python
agent = client.beta.agents.create(
    name="Ops Agent",
    model="claude-opus-5-6",
    tools=[
        {
            "type": "agent_toolset_20260401",
            "default_config": {"permission_policy": {"type": "auto"}},
            "configs": [
                {"name": "bash", "permission_policy": {"type": "always_ask"}},
            ],
        },
    ],
)
```